**MCP Inspector TUI client (`--tui`)**

The TUI client is the interactive terminal UI of the MCP Inspector, the tool for testing and debugging Model Context Protocol (MCP) servers. It is intended for cases where a browser isn't available or isn't wanted. The `--tui` flag selects it, and the command that launches the server follows the flag, as in this example with a local Node server.

```bash
npx @modelcontextprotocol/inspector --tui node path/to/server/index.js
```